Pet adoption profiles on a shelter's website started showing `[object Object]` where a cheerful bio should be. The developer had generated the bios with Claude in one background job and dropped the reply straight into the page template as if it were a string.

In Claude's Message Batches API, a result whose type is `"succeeded"` holds the model's reply at `result.result.message`. The reply's `content` is a list of blocks, and each block has a `type`. The words are in `block.text` on blocks where `block.type === "text"`, so the TypeScript code loops and checks:

```typescript
for await (const result of await client.messages.batches.results(
  messageBatch.id,
)) {
  if (result.result.type === "succeeded") {
    for (const block of result.result.message.content) {
      if (block.type === "text") {
        console.log(`[${result.custom_id}] ${block.text}`);
      }
    }
  }
}
```

The shelter's template should receive `block.text`, matched to the right animal through `result.custom_id`.